**Q: I remember `/agents` in Claude Code opening a menu where I could build and delete subagents. Now it only prints a message. Is my install broken?**

Your install is fine; the command behaves differently by version. On Claude Code v2.1.197 and earlier, `/agents` opens an interactive wizard with two tabs: **Running**, which lists live subagents, and **Library**, for creating, editing, and deleting them.

On later versions, running `/agents` prints a reminder to either ask Claude or edit `.claude/agents/` and `~/.claude/agents/` directly. Subagents are Markdown files with YAML frontmatter, so you can have Claude write one or change the files yourself. `.claude/agents/` holds subagents for the current project, and `~/.claude/agents/` holds those for all your projects.